**Can my Zoom Linux bot tell "still connecting" apart from "the host hasn't shown up yet"? I believe they're separate states.**

They are. The Zoom Meeting SDK Linux reference in the partner-built Zoom plugin (anthropics/knowledge-work-plugins) lists `MEETING_STATUS_CONNECTING` for connecting and `MEETING_STATUS_WAITINGFORHOST` for waiting for the host as distinct values of `MeetingStatus`, the type that `GetMeetingStatus()` on `IMeetingService` returns.

Five other values appear alongside them. `MEETING_STATUS_IDLE` means there is no meeting, and `MEETING_STATUS_INMEETING` means you are in the meeting. `MEETING_STATUS_RECONNECTING` covers reconnecting, `MEETING_STATUS_FAILED` reports a failure, and `MEETING_STATUS_ENDED` means that the meeting has ended.